Tomás, a student building his first Go program that gives Claude for Desktop new tools, wants a trace of what his code is doing. He has been warned that printing to the console can break things, so he has been commenting out every print statement before each test run.

He doesn't need to give up logging. In a STDIO-based Model Context Protocol (MCP) server written in Go, `log.Println()` is safe because it defaults to stderr. A logging library that writes to stderr or to files works too. The swap is one word:

```go
// Bad (STDIO)
fmt.Println("Processing request")

// Good (STDIO)
log.Println("Processing request") // defaults to stderr
```

The first version goes to stdout, where it corrupts the server's JSON-RPC messages and breaks the server. The second leaves stdout untouched, so Tomás can keep his trace lines in place.